A clinic administrator wants to compare three funding outcomes without scrolling up and down between unrelated pictures. His draft message just says to chart each of the three cases, and he suspects he will end up lining them up by eye.

Two phrases change the result in a Claude chat. Asking for the scenarios "side by side" with a toggle "between dollars and percentages" is the wording that produces a single comparison view rather than three separate charts. He could rewrite his request like this:

```
Show me three scenarios side by side: funding drops, stays flat, grows a bit. I want to flip between dollars and percentages.
```

With his total and rough category split included, Claude draws the stacked bars next to each other with the toggle at the top.